**`PreCompact` hook (Claude Agent SDK)**

`PreCompact` is a Claude Agent SDK hook event, meaning a callback point in the agent loop, that fires before context compaction. Compaction summarizes older conversation history to free space in the context window. The common use of `PreCompact` is to archive the full transcript before it is summarized. The hook receives a `trigger` field whose value is `manual` or `auto`, and it is supported in both the Python and TypeScript SDKs.